**Detecting failed transcript mirroring and removing sessions**

When the Claude Agent SDK for TypeScript mirrors transcripts to an external store (the alpha `sessionStore` option) and a batch written by `sessionStore.append()` fails, the failure shows up as a message with this subtype:

```ts
subtype: 'mirror_error'
```

Its type, `SDKMirrorErrorMessage`, joined the `SDKMessage` union in release 0.2.113. For getting rid of a session, whether it lives on disk or in a `SessionStore`, that release supplied the function `deleteSession()`.